**During a planned key rotation, could my verifier meet an Access Transparency checkpoint signed by a key that isn't listed yet?**

Not in a planned rotation. Checkpoints are the signed statements that commit to the contents of your Access Transparency log (beta). The log's verifier keys endpoint, reached through the Compliance API like the rest of the log, returns the public keys that sign them, so keys are served in-band.

For a planned rotation, Anthropic adds the new key to that list before the key starts signing. Earlier keys stay listed, which means the checkpoints you already saved keep verifying after the rotation. To establish that a checkpoint came from Anthropic's log, confirm that the signing key appears in Anthropic's published key fingerprints.